**Same prompt falls back without streaming, refuses with streaming**

*No schema, a few tools, Claude API server-side fallback beta. Are tools simply unsupported on fallback models when streaming?*

Tools are supported: a fallback model can call them just as the requested model can. The difference is probably timing. When a streamed refusal lands while a tool-use block is still open, the API returns the refusal without retrying. That holds for client tools, server tools and MCP tools, and the open block's input can be cut off, so don't treat it as complete.

A non-streaming request without a schema is retried at that same point, which explains your two results. The streamed refusal can still have a token for a retry that you make yourself.